Every few minutes, Claude Code stops to ask Anneke, a front-end developer, whether it may run another shell command. She has been approving them one at a time, though only a handful of commands actually worry her. She wants everything else to run without asking.

Claude Code supports this by pairing an allow rule with a hook:

1. Add `"Bash"` to the allow list, so Bash commands run without prompts.
2. Register a PreToolUse hook, a custom shell command that runs before the permission prompt, which rejects the specific commands she wants blocked.

The pairing works because a blocking hook takes precedence over allow rules. A hook that exits with code 2 stops the tool call before permission rules are evaluated, so the broad `"Bash"` entry can't let a rejected command through. Anneke now maintains a short list of rejections in her hook.